Priya runs disputes for a logistics company, and her team's chart of who approves what already sits in a shared document. She does not want to retype it while setting up a new tool.

The `/cold-start-interview` skill, the setup interview of the litigation-legal plugin in the GitHub repository anthropics/claude-for-legal, is written to avoid that. It tells Claude to assume that material such as a company description, playbook, escalation matrix, style guide, handbook, jurisdiction list or matter portfolio is probably written down somewhere, and to ask for a link or a paste before asking anyone to type it from memory. For anything longer than a sentence, the default ask is "Paste a link or a doc, or give me the short version." The skill's reasoning is that an interviewer who makes people re-type what they have already written has failed the first job of an interviewer.